Before approving a junior colleague's plan to draft a campaign with Claude, a marketing director at a hotel group asks what exactly she will have to review.

The email-sequence skill in Anthropic's Marketing plugin defines an output with six sections. First is a sequence overview table with columns for number, subject line, purpose, timing, primary CTA (call to action) and condition. Second are the full email drafts, each with subject line options, preview text, purpose, body copy, CTA, timing and segment notes. Third is a text-based flow diagram showing the email flow, branching paths and exit points. Fourth come branching logic notes, a reference list of all conditions, exits and suppressions. The fifth section holds A/B test suggestions, and the sixth lists metrics to track.

The director can scan the overview table for the plan's shape and then read the drafts for wording.